Amazon Bedrock and Google Cloud's Agent Platform each handle encryption at rest for Claude Code data in their own way. Amazon Bedrock uses AES-256 with AWS-managed keys, and customer-managed keys are available through AWS KMS. Google Cloud's Agent Platform uses Google-managed encryption keys, and CMEK (customer-managed encryption keys) is available as well.